**Q: The schema for `precondition` on `anthropic_beta_memory` seems to list `content_sha256` inside `content_sha256`. I read that as two real levels of nesting with the same name. Am I reading it properly?**

You are. In the Anthropic Terraform provider, `precondition` (the condition a memory must meet for an update to apply) requires a nested attribute named `content_sha256`. That nested attribute, `precondition.content_sha256`, holds an optional string that is also named `content_sha256`.

The inner string is the expected hash of the stored memory, given as 64 lowercase hexadecimal characters. It typically comes from the `content_sha256` returned by a prior read or list call. You can also compute it locally as the SHA-256 of the UTF-8 content bytes, because the server applies no content normalization.